# Troubleshooting: the agent version list on Amazon Bedrock looks incomplete

**Symptom.** A call to `GET /anthropic/v1/agents/{agent_id}/versions`, the beta List Agent Versions endpoint for Managed Agents in the Claude API on Amazon Bedrock, returns 20 versions even though the agent has more.

**Cause.** The endpoint splits its results into pages. The optional `limit` query parameter, an int32 number, caps the results per page, and it defaults to 20 when the request omits it.

**Check.** Look at `next_page` in the response body. A string there is a cursor, a token that marks where the next page begins, and it means that more results remain. The list is finished when `next_page` is null or when the field is absent altogether.

**Fix 1: ask for larger pages.** Raise `limit`, up to its maximum of 100:

```
GET /anthropic/v1/agents/{agent_id}/versions?limit=100
```

**Fix 2: follow the cursor.** A larger page is still only one page, so an agent with more than 100 versions needs several requests. Send the `next_page` value in the optional `page` query parameter, which takes a string:

```
GET /anthropic/v1/agents/{agent_id}/versions?limit=100&page=<next_page value>
```

Repeat until no cursor comes back.

**Related mistake: treating `page` as a page number.** The `page` parameter expects an opaque cursor, meaning a value that the client passes along without interpreting it. The cursors returned in `next_page` match the pattern `^page_[A-Za-z0-9_-]+$`, so a bare number such as 2 is not one of them.

**Related mistake: testing only for null.** Code that stops when `next_page` equals null must also stop when the field is omitted.